**Granting a pending spend limit increase through the Claude API**

A spend limit increase request that is still pending can be granted programmatically. The caller takes the request's `spend_limit_increase_request_id` and sends a `POST` to the path that ends in `/approve`:

```
POST /v1/organizations/spend_limit_increase_requests/{spend_limit_increase_request_id}/approve
```

This operation acts on pending requests, and it belongs to the Claude API's beta organization endpoints under the name Approve Spend Limit Increase Request.